Allium, the Claude marketplace connector for querying and analyzing blockchain data, lists tools for catalog metrics, skills, and compute profiles among its 24 tools.

Catalog metrics:
```
get_catalog_metric
list_catalog_metrics
```

Skills:
```
get_skill
list_skills
```

Compute profiles:
```
list_compute_profiles
```

Catalog metrics and skills each have a get tool and a list tool, and compute profiles have a list tool.